# How to Recover from a Failed Spend Limit Apply

The `anthropic_beta_spend_limit` resource belongs to the Anthropic Terraform provider (`anthropics/anthropic`), which is public beta pre-release software. The resource defines a configured spend limit, a cap on metered spend for one scope and period. When an apply does not succeed, work through these checks.

**Step 1: Confirm the arguments.** Both `amount` and `scope` must be present. Only `betas` and `period` may be left out.

**Step 2: Match the scope to the organization.** A 400 response results from an unsupported combination. Claude Enterprise organizations set `user` limits, while Claude Console organizations set `organization` and `workspace` limits. No other pairing is accepted.

**Step 3: Check preview access.** Setting `organization` and `workspace` limits through the API is in an early access preview. To request access, contact your Anthropic account team.

**Step 4: Find out whether any limit is still in force.** Changing `scope` or `period` destroys and re-creates the resource, because neither supports an in-place update. Terraform removes the old limit before it creates the new one. If that create failed, for example because the API refused the new `period`, then neither the old nor the new limit exists. The gap lasts until the next successful apply, so correct the configuration and apply again.

**Step 5: Review `betas`.** This optional List of String supplies values for the `anthropic-beta` header in addition to the provider's `betas`. When the API stops accepting one of the values, fix the list and run:

```shell
terraform apply -refresh=false
```

A change confined to `betas` updates the resource in place, without the replacement described in Step 4.